**Telling Claude Desktop how to reach and authorize with Box**

For Claude Desktop on third-party inference to reach Box, it needs the **URL** `https://mcp.box.com`, the **Transport** **Streamable HTTP**, and the **Authorization server** `["https://api.box.com"]`. Since a Box admin created the client, **OAuth** is set to **Bring your own client**, and **Client ID** takes the value copied from the Box Admin Console. **Client secret helper script** takes the full path of the on-device script that prints the secret. These values form the managed MCP server entry named `Box` in the Enterprise Admin Console, or `Box-macOS` and `Box-Windows` when both operating systems are in use.